**Which models support adaptive thinking on the Claude API?**

*I call Anthropic's Claude API directly. Is adaptive thinking limited to the 5-series models, and does Managed Agents have a shorter list?*

No on both counts. On the Claude API, adaptive thinking (Claude deciding per request whether and how long to reason) covers the same models in the Messages API and in Managed Agents, and several 4.x models are included:

- **Claude Fable:** 5.2, 5.1, and 5
- **Claude Mythos:** 5.2, 5.1, 5, and Claude Mythos Preview
- **Claude Opus:** 5.6, 5.5, 5, 4.8, 4.7, and 4.6
- **Claude Sonnet:** 5.6, 5.5, 5, and 4.6
- **Claude Haiku:** 5.5

An application on Claude Opus 4.6 or Claude Sonnet 4.6 can therefore use the feature through either API.